Looking through the history of her bike-share rebalancing agent, a developer sees one gap: the 6 PM slot has a failure, and nothing happened again until 7 PM. She had expected a second attempt a few seconds later.

The agent is a scheduled deployment in Claude Managed Agents (beta, header `managed-agents-2026-04-01`), and each attempt to start a session is logged as a deployment run. If creating the session is rate-limited, the run is recorded at once as `session_rate_limited_error` and isn't retried. The next try comes at the next scheduled occurrence, 7 PM in her case. These failures show up in Python with:

```python
for run in client.beta.deployment_runs.list(
    deployment_id=deployment.id,
    has_error=True,
):
    print(run.created_at, run.error.type, run.error.message)
```

This applies to session creation only. Once a session exists, it handles rate limits on its underlying API calls itself.